Before presenting slides made with an AI assistant, an educator should confirm the facts, mark spots that need images or citations, and record what the AI contributed. Getting to that point involves telling the AI about the course, the presenter's style, any templates or visual preferences, and which content belongs on screen rather than in speech. An outline comes first, then one crucial slide worked out jointly, then the complete deck. Claude Academy's AI Fluency for Educators course sets out this sequence as Option 1, Lecture Slide Deck, of its Lesson 4 exercise.